**Q: Two coworkers can't finish the Claude Code browser sign-in. One sees "couldn't verify your browser", the other "Incompatible browser extension or network configuration". Same cause?**

They point to two different browser checks, and a proxy can block either one.

The "couldn't verify your browser" failure can come from the hCaptcha check, which needs `hcaptcha.com` and `*.hcaptcha.com` for both claude.ai and Anthropic Console accounts. For claude.ai accounts, the same check also uses `captcha.claudeusercontent.com`, and blocking that host can make sign-in fail too.

"Incompatible browser extension or network configuration" is shown by a Cloudflare browser check that claude.ai can present before a page loads, including during claude.ai account sign-in. When a proxy blocks `challenges.cloudflare.com`, that check doesn't finish and displays the message.